**Q: Can Claude Code check something for me every few minutes? And how would I stop scheduled jobs if they get out of hand?**

Claude Code 2.1.71 (March 7, 2026) added the `/loop` command, which runs a prompt or a slash command on a recurring interval:

```
/loop 5m check the deploy
```

That release also added cron scheduling tools for recurring prompts within a session.

A way to stop those jobs came three days later. Claude Code 2.1.72 (March 10, 2026) added the `CLAUDE_CODE_DISABLE_CRON` environment variable, which immediately stops scheduled cron jobs mid-session. You need 2.1.71 or later for `/loop` and the scheduling tools, and 2.1.72 or later for the variable.